A recruiter stars the applications she likes and wants something to happen at that moment, not when the mail first lands. Her colleague, who maintains the team's mail assistant, assumed that automation could react only to incoming messages.

In the email-agent demo of the Claude Agent SDK (anthropics/claude-agent-sdk-demos), a listener is a TypeScript script whose `config.event` field picks its trigger, and six events are available:

- `email_received`: a new email arrives
- `email_sent`: the user sends an email
- `email_starred`: an email is starred
- `email_archived`: an email is archived
- `email_labeled`: a label is added to an email
- `scheduled_time`: a time-based (cron) trigger

The recruiter's case calls for `email_starred`:

```typescript
export const config: ListenerConfig = {
  id: "shortlisted_applications",
  name: "Shortlisted Applications",
  enabled: true,
  event: "email_starred"
};
```